Start time decides whether a Claude Tag session gets revised guidance. Take two sessions in Slack that use the same tools: one began before an admin's edit and one began after it. Only the second receives the new text, whichever attached channel or workspace it runs in. The edit in question is an update to a Bundle's instructions, a Bundle being the named set of access that those channels and workspaces share. Such updates go through the Claude Tag API, which is a beta restricted to Claude Enterprise organizations.